Priya has just become head of sales at a company that sells developer tooling. Her buyers are engineers and technical leads, and she wants a way to work on finding and understanding them from inside Claude, where her team already drafts outreach. Browsing the Claude marketplace, she finds a connector called Onfire, listed under the line "GTM intelligence, prospecting, and buying signals." GTM stands for go-to-market, the work of reaching and selling to customers. Onfire describes itself as an AI revenue-intelligence platform built for technical-buyer GTM, which matches the audience Priya sells to. The listing sits at claude.com/marketplace/plugins/onfire and carries an "Add to Claude" button, which is where she starts when she wants Onfire's prospecting and buying-signal data available in her Claude conversations.